**Q: When I merge a Claude Managed Agents session's event history with the live stream after reconnecting, I add every history ID to my dedupe set. Some history events have no `processed_at`. Should those be handled differently?**

Yes. An event without `processed_at` is still queued, and the stream will send it once it has been processed. Skip it entirely: don't yield it from history, and keep its ID out of the set. If you record the ID early, your dedupe check will discard the event when the stream delivers it.

In Python with the beta sessions API, where `history` comes from `client.beta.sessions.events.list(session_id=session_id)`:

```python
seen = set()
for ev in history:
    if not ev.processed_at:
        continue  # queued; arrives later on the stream
    seen.add(ev.id)
    yield ev
```